`ToolTimeout` in the Go SDK changes how long the Claude Managed Agents session tool runner allows a custom tool call, meaning a call to a tool that your application executes. The runner, which also exists in the Python and TypeScript SDKs, gives each call 325 seconds. It works through calls one at a time as well. A session that uses async tools or subagents should raise `max_concurrent_calls` if its tools can overlap.